A developer who has only an error message, or only a symptom to describe, has enough to start a bug fix: given either one, Anthropic's agentic coding tool traces the issue across the codebase, finds the root cause and puts a fix in place. New functionality starts just as simply, with a plain-language description, which the tool turns into a plan, then into code spanning several files, and finally checks that it works. The tool that handles both workflows is Claude Code.